**Where the runners live decides the systemd kill mode**

Runners that vanish without draining their sessions or running the `post-session` hook can be a side effect of how systemd stops the orchestrator in a Claude Code self-hosted environment (public beta; Team and Enterprise). It happens when the `spawn-runner` hook launches runners as processes inside the orchestrator's unit and systemd signals only the main process: the runners never see `SIGTERM` and later receive `SIGKILL`. If the hook instead hands its workload to a platform and exits, signaling only the orchestrator, running as the unit's main process, is the recommended setup. The systemd setting behind both outcomes is `KillMode=mixed`.